A market-research agent does long analyses on Claude Opus 5.5. The developer is choosing a second model that can take over mid-analysis without losing what the first one worked out.

On Claude Platform, that earlier reasoning is stored in `thinking` blocks, and only a fixed set of other models reads the blocks that Claude Opus 5.5 produces:

- Claude Fable 5.1
- Claude Mythos 5.1
- Claude Fable 5.2
- Claude Mythos 5.2
- Claude Opus 5.6
- Claude Sonnet 5.6

The rule holds on every platform that offers both models. Picking from this list keeps the reasoning.

A model outside it, such as Claude Opus 5 or Claude Sonnet 5.5, still answers with a 200 whether `prefix_mismatch_behavior` is `"error"` or `"drop_block"`. The Claude Opus 5.5 blocks are left out of that call, and with the beta header on they are reported as `model_binding_mismatch` drops.